**`_meta.ui.visibility: ["app"]`**

`_meta.ui.visibility: ["app"]` is the marking that keeps an MCP tool from appearing in Claude's tool list. The payload-budgeting reference of the `build-mcp-app` skill, in Anthropic's mcp-server-dev plugin, says to apply it to a helper tool that serves heavy assets such as geometry or image bytes. That helper exists for the MCP app's widget, the interactive UI rendered inline in chat, which calls it after mount through `app.callServerTool`.